**Where to cut a conversation when kept turns carry thinking**

Keep-tail compaction is a form of on-demand compaction in the Claude Messages API. An application sends its older turns to be summarized, receives a summary block, and then sends that block followed by the most recent turns word for word. The feature is in beta on select models, and both the compaction request and the requests that continue from the summary carry the beta header `compact-2026-09-04`.

No parameter chooses the kept turns. The application picks a cut point in its own history: messages before the cut are summarized, and messages from the cut onward are kept exactly as they were, thinking blocks included.

Those thinking blocks need attention in one situation: when the application sends thinking blocks back on a model with preserved thinking. In that case the thinking inside the kept turns remains valid only while the conditions for kept thinking hold, and one of those conditions restricts where the cut may fall.

Two placements are known to satisfy that condition:

1. **A turn boundary.** The cut falls between an `assistant` reply and the `user` message that follows it, so the kept part begins with a `user` message.
2. **The end of an earlier request.** The application compacts exactly the `messages` of a request it has already made and keeps everything that the history has gained since that request.

Either placement meets the condition on cut position only. The other conditions for kept thinking must still hold for the thinking to stay valid.